**Where do I find usage stats for the Claude Code plugin I wrote?**

*I figured Claude Code sends authors some kind of report on how often their plugin runs. I can't find it.*

Claude Code doesn't report a plugin's usage back to its author. Usage is recorded on the machine of each person who installed the plugin, so what you can learn depends on your relationship to those people. If you administer Claude Code for their organization, OpenTelemetry events and the Analytics API count installs and skill activations. If they are teammates, you can ask them to check on their own machines. When neither applies, Claude Code gives you no usage signal for that plugin. Usage of a plugin listed in Anthropic's directory is a separate case, covered under "Track published plugin usage" on claude.com.